Pause one organization, not the whole export. When transcripts of local sessions (run on users' machines) keep failing in the Compliance API for an organization that uses a customer-managed key, session metadata in all organizations and transcripts in the other linked organizations are unaffected and can still be collected. For the failing organization, halt the transcript walk, check the key in your key management service, and drop the `page` parameter when you restart each session on a later run. The trigger is a recurring 503 on the messages endpoint reading "Captured content is temporarily unavailable. Try again shortly."